**The Thinking switch in the Claude Code VS Code extension**

The **Thinking** switch controls extended thinking, the feature that lets Claude spend more time reasoning through complex problems. To disable extended thinking, type `/` in the prompt box at the bottom of the chat panel and turn the **Thinking** switch off. This works only on models that allow extended thinking to be turned off.